Two weeks after giving the product team a shared monthly Claude amount, an admin can't tell whether he chose sensible figures. It is the 14th, three quarters of the money is gone, and the same people keep asking for more.

His Claude Enterprise organization uses a pooled group budget (beta), one amount the group shares on top of each member's own monthly limit. Two signals show whether the amounts are right: the pool's usage and the number of requests under Review requests.

If a pooled budget is 75% used before the 20th of the month, consider raising it by 50%, for example from $2,000 to $3,000. If users keep requesting more, raise the member monthly limit. Both signals apply to his team, and he can change both amounts through "Edit limits" on the "By group/tier" tab in Organization settings > Usage.